**Q: What can I put in `default_config` for the memory toolset on a Bedrock agent in Terraform?**

Two attributes, and both are optional. In the Anthropic Terraform provider, the `anthropic_beta_bedrock_agent` resource represents a Managed Agents agent on Amazon Bedrock, and its `tools.memory_toolset_20261030.default_config` accepts `enabled`, a Boolean, and `permission_policy`, a set of nested attributes. `default_config` is the default configuration applied to all tools in the memory toolset. The `enabled` attribute decides whether those tools are available to Claude by default, and `permission_policy` decides whether their calls are auto-approved or require confirmation. This `tools` value sets both:

```terraform
tools = [{
  memory_toolset_20261030 = {
    default_config = {
      enabled           = true
      permission_policy = { always_allow = {} }
    }
  }
}]
```

The provider is in public beta, so breaking changes may require updates to a configuration.